Whole workflows rather than single tasks is the vision of AI support that one organization sees in Claude's nonprofit skills, after Claude initially saved its staff time on things like formatting; that view comes from Start Early. Another testimonial for Claude for Nonprofits describes the skills retrieving relationship history from a CRM, linking a funder's goals to programmatic work, and surfacing funding opportunities. That account is StriveTogether's.